Pairing an agent with an environment is what a session does in Claude Managed Agents, and it refers to each of them by ID. A Ruby application makes the pairing with `client.beta.sessions.create`, part of the SDK's beta namespace. The agent reference is the hash `{type: "agent", id: agent.id, version: agent.version}`, while the environment reference is `environment.id`. The example also passes `async_tools: {type: "enabled"}` and the title `"Quickstart session"`. A session needs an agent that already exists, so create the agent first.

```ruby
agent_ref = {type: "agent", id: agent.id, version: agent.version}

session = client.beta.sessions.create(
  agent: agent_ref,
  environment_id: environment.id,
  async_tools: {type: "enabled"},
  title: "Quickstart session"
)
```